**Q: Claude for Excel keeps citing things like FCCR!D14. Quick way to get to that cell?**

Click the reference. When Claude for Excel flags a cell in its sidebar, clicking it makes Excel jump to that cell, so FCCR!D14 takes you to cell D14 on the FCCR sheet, which in this credit spread example holds fixed charge coverage.

Once you are there, check the formula and the inputs before you agree to change anything. If Claude says fixed charge coverage is 1.18x against a 1.20x minimum because of a new equipment lease, look at how the cell calculates that figure and what feeds it, and then decide whether to accept the edit.